A Go chat interface that displays Claude API responses needs to skip one kind of block when the beta compaction feature is enabled. Compaction can add a content block with a summary, and secrets may be in that summary, which rules it out for both user-facing output and logs. In a response from `client.Beta.Messages.New`, the Anthropic Go SDK types it as `anthropic.BetaCompactionBlock`, detected with a type assertion during iteration.

```go
for _, block := range resp.Content {
    if _, ok := block.AsAny().(anthropic.BetaCompactionBlock); ok {
        continue // never display or log the summary
    }
    // handle the other blocks
}
```